The pushed authorization request (PAR) is the second of two ways to begin an authorization in Sign in with Claude, a beta service whose endpoints, parameters and behavior can change. The first way writes the values into the authorization URL that the browser opens. With PAR, your back end delivers them to `auth.claude.com` itself, along with its client assertion (a short-lived JWT from your identity provider), and gets a short-lived `request_uri` in return. The browser then carries your client ID and that `request_uri`, nothing more. Pick PAR when the values should stay out of the browser. Public clients use it without an assertion.